The Safety data bucket is the bucket in your own cloud account that a workspace uses for Sealed Safety Data, which is prompts, responses, and model reasoning encrypted in Anthropic's format. Storing the data this way is called customer-owned storage. Enterprise Frontier Safeguards (EFS, in beta) requires such a bucket. You choose it in the Claude Console, on the workspace's Data retention page, under **Sealed Safety Data storage**.